**The setup component in release 3.0.0: its image and its CA**

The setup component of the Claude Enterprise MCP tunnel stack had no image of its own in release 3.0.0, published December 15, 2026. It ran from `tunnel-gateway` `v1.0.0`, the same image that served as the proxy. When the component created a certificate authority (CA), that CA used ECDSA P-384.